**I assumed an experimental MCP extension repo belongs entirely to whichever maintainer opened it. Who actually runs it?**

That assumption doesn't match SEP-2133, the Final-status Model Context Protocol extensions proposal created 2025-01-21. Any maintainer MAY create the repository, but an experimental extension MUST be associated with a Working Group or Interest Group, and that group's maintainers handle the repository's day-to-day governance.

Above them, the MCP core maintainers keep oversight of every experimental extension repository, and that oversight includes the ability to archive or remove one. SEP-2133 records the design as it was accepted, so changes made after finalization appear in the current MCP specification and its changelog.